Inside a firmware-porting agent sits a small loop: if a reply runs out of room, run the task again with the same settings, and after three misses allow longer replies. The logs show the same tasks being cut off repeatedly.

The limit is `max_tokens`, the Claude API's cap on the length of one response, and a cut-off reply carries `stop_reason: max_tokens`. Retrying capped attempts rarely helps. At the same cap, most of them fail again. At a higher cap, the developer also pays for the wasted attempt, since a discarded turn is still billed.

A better design gives the first attempt enough room. For agentic work, set `max_tokens` to 64,000, or to the maximum of 128,000 when a single cut-off attempt is costly, and stream responses that large. Billing covers the tokens generated, not the cap, so short turns do not cost more under the larger setting.